Priya, a frontend developer, gets a message from a colleague with a link to a GitHub repository that holds a Claude Code plugin for reviewing accessibility. She wants to try it on the branch she has open, without first looking up a setup procedure.

In the terminal, Claude Code can install a plugin straight from its git address. Version 2.1.337, released on December 4, 2026, added `/plugin install <git address>`. The address can be typed or pasted in any of three forms: one that starts with `git@`, one that starts with `https://`, or the short `owner/repo` form. The plugin is usable right away once it is installed.

```
/plugin install acme/a11y-review
```

Here `acme/a11y-review` stands for her colleague's repository. Priya runs `claude --version` first to confirm that her installation is 2.1.337 or later.